# Briefing: The Mapping Verification Checklist

**What it is.** The Mapping Verification Checklist belongs to the pitch-deck skill of the Pitch Agent plugin in Anthropic's `anthropics/financial-services` GitHub repository. It appears in `slide-templates.md`, the skill's reference on mapping source data to a pitch deck template.

**When it runs.** The checklist is completed before moving to formatting, and its purpose is to verify that the mapping is complete.

**How it is organized.** There are four categories: Data Completeness, Data Accuracy, Logical Consistency and Source Attribution.

**Data Completeness** has three items. Every template placeholder has source data mapped to it. All source citations are recorded for footnotes. No placeholder in [brackets], the text a template uses to show what should be replaced, is left unmapped.

**Data Accuracy** asks that figures match the original documents exactly and that years and time periods are correctly noted. Company names must be spelled correctly. Calculated values, specifically consensus figures, projections and multiples, must be verified.

**Logical Consistency** looks at how the pieces fit together. Included and excluded market segments should be logically coherent, and historical data should come before projected data chronologically. Comparison data should use consistent time periods, and totals and subtotals should sum correctly.

**Source Attribution** requires that every data point can be traced to a source. Source names and publication years are recorded, and footnote numbers are assigned for special notes.